A parking-garage operator's developer has written a background thread that fetches Google tokens, swaps them for Claude API access and tracks expiry. Now a PHP customer portal and a Rust gate-log summarizer on Google Cloud need the same thing, and rewriting it twice looks tedious.

The Anthropic SDKs handle this Workload Identity Federation exchange and refresh loop once one option is supplied:

- PHP: `identityProvider`
- Rust: `.identity_token()`
- Python: `identity_token_provider`
- TypeScript: `identityTokenProvider`
- Go: `option.WithFederationTokenProvider()`
- Java: `IdentityTokenConfig`
- C#: `IdentityTokenProvider`

Where the option takes a token provider, pass one that returns a fresh identity token from the Google Cloud metadata server. Google's tokens expire after roughly 1 hour, and with a provider the SDK calls it again and redoes the exchange at `POST /v1/oauth/token` before expiry.